**Q: I remember a figure of about two months to contain an insider incident. Is that the number Anthropic's Deputy CISO cites, and why does he bring it up?**

Your memory is right: the figure is 67 days. Jason Clinton cites Ponemon Institute's 2026 Cost of Insider Risks report, which found that organizations took an average of 67 days to contain an insider incident, even after years of investment in dedicated insider risk programs. In his CISO's guide to agentic AI, Clinton compares a misaligned agent to an insider attack and says the operational difference is response time. At agent execution speeds, he argues, responses measured in days are too long, and 67 days is "the wrong unit of measurement entirely."